**Allow plugin-listed web requests** is a toggle in **Settings > Capabilities** to check when Claude doesn't use an API key you saved for Claude Science (beta). Make sure it is on, and also take the site off your list of allowed websites. On Team and Enterprise plans, an Owner controls both the toggle and the allowed websites, so members need to ask one.